Does a Claude request have to choose between cheaper reuse of stored prompt content and the 50 percent discount for asynchronous processing? It does not: both apply to the same request. The 1.1x charge for US-only inference combines in the same way, so a cache read on Claude Sonnet 5.6 rises from $0.10 to $0.11 per million tokens, and other models start from their own read prices. The rule is that prompt caching multipliers stack with other modifiers, including the Batch API discount and data residency.